`onboarding` is the setup skill of Claude for Manufacturing, Anthropic's reference-implementation plugin in the claude-plugins-official repository. Phrases such as "set us up", "configure the plugin" or "our shifts changed" start it. The skill tests which systems it can reach, locates the folder where scheduled exports arrive and confirms what each file holds, establishes the shift pattern and the start of the production day, and picks up the names the plant uses for things. It ends with a list of missing items and the skills each gap limits. Unknowns are deferred and never block setup.